**Q: I maintain an MCP client. Under SEP-2567, can `tools/list` still come back different from one connection to the next?**

Not because of the session or the connection. Under SEP-2567, the Model Context Protocol proposal created 2026-03-11, list endpoints are session-independent: the results of `tools/list`, `resources/list` and `prompts/list` have no per-session or per-connection scope to depend on, since the proposal removes sessions.

That does not make the lists permanent. They can still change for other reasons, such as a server deployment or auth changes. SEP-2567 does not define how to cache or invalidate lists in those cases. Those mechanics are specified separately in SEP-2549, which describes a server-advertised TTL plus `notifications/*/list_changed`.